**One process, many clients, one URL**

When a Model Context Protocol (MCP) server needs to run as its own independent process and serve several client connections, the Streamable HTTP transport describes that arrangement. In revision 2026-07-28, such a server is required (MUST) to offer exactly one HTTP path that accepts POST, for instance `https://example.com/mcp`. Clients direct their messages to that path, and the protocol calls it the MCP endpoint.